**I've been using CLAUDE.md for setup notes and project quirks, and I suspect it's worth more if the whole team shares it. Am I on the right track?**

Yes on both counts. CLAUDE.md is a file that Claude automatically pulls into context at the start of a new Claude Code conversation. Anthropic's guide "Scaling agentic coding across your organization" calls these files an ideal place for documenting repository etiquette, developer environment setup and any unexpected behaviors particular to a given project. It then says their real power emerges when they are shared strategically across teams and organizations, "creating a knowledge layer that scales AI-powered development."